Control your Mac is a plugin listed on the Claude marketplace at claude.com/marketplace/plugins/control-your-mac. It executes AppleScript commands using `osascript`, which lets Claude automate tasks on macOS systems. The listing sums up its function in one line: "Execute AppleScript to automate tasks on macOS." A person who wants the plugin adds it through the listing's "Add to Claude" link.